Homeowners using a garden-design app wait with a spinner while a helper agent works out the planting scheme. As a stopgap, the developer fakes a typing animation once the finished scheme arrives. Real live text needs a change to the helper's instructions.

Claude Managed Agents (beta) previews plain assistant text on a thread's stream, but never the reply a subagent sends to its coordinator, which rides `agent.thread_message_sent`. The helper's prompt therefore has to set an order, for example:

```
First write the full planting scheme as a plain assistant message in your
own thread. Report to the coordinator only after that.
```

The first step now produces deltas. To receive them, the app opens the helper's own thread stream, because the session-level stream previews only the primary thread:

```
GET /v1/sessions/{sid}/threads/{tid}/stream?event_deltas%5B%5D=agent.message
```